**`stop_details.recommended_model` when no fallback runs**

`stop_details.recommended_model` is a field on a Claude API refusal. With server-side fallback (beta), which retries a refused request on another model, its value depends on why no retry happened. If the fallback model was rate limited or overloaded, the field names that model. The value is `null` for five other causes: a workspace rate limit of 0 on the fallback model, an excluded refusal category, default routing with no model for the category, a tool-use block open in a stream, and a declined compaction summary.